**How do I see every version of a skill I have on the Claude API?**

*I have one skill's ID and want to know which versions exist for it. Is there a call for that?*

Yes. The Claude API has a List Skill Versions endpoint for this:

```
GET /v1/skills/{skill_id}/versions
```

Send a GET request with the skill's identifier in place of `{skill_id}`, and the response lists the versions belonging to that skill. The call is scoped to a single skill, since the ID is part of the path, so checking three skills takes three requests. Versions come back as `SkillVersion` objects inside a `data` array, one page at a time.